`scripts/build_daemon.sh` is the preferred referee for the survey build step in Anthropic's Claude Code Migration Kit, according to `prompts/05-survey-build.md`. The human starts it once, substituting the project's build command for the placeholder:

```
./build_daemon.sh --cmd "[build command]"
```

After that, it reruns the build whenever the tree changes. Each round's output lands in `migration/build-output-rN.txt`. Fixers, which write patches for the build errors, consume these numbered output files and never run the compiler.